# How to move Claude Code from managed-settings.json to the Enterprise Admin Console

Claude Desktop third-party (3P) organizations can retire `managed-settings.json` by putting most of its settings in the Enterprise Admin Console and taking the file off developers' computers. Developers then receive the settings when they sign in to the organization from Claude Code, in the terminal or in VS Code.

Confirm three things first. You must be an Owner or Primary Owner of the organization. Your developers must be members of it, like your Claude Desktop users. The **Connection** page under **Organization settings > Desktop 3P** must be saved, with a provider other than Claude Platform on AWS or Claude Models on Google Cloud (Anthropic managed).

Then work through these steps in order:

1. Review the settings that are already saved in the console.
2. Prepare the connection to your provider or gateway.
3. If developers' computers have Claude Code managed settings (Claude Code settings that you deploy to the machine), move them into the console.
4. Turn on sign-in from Claude Code for a pilot group. If that isn't possible, choose a few developers to act as the pilot.
5. Remove all of the managed settings from the pilot computers. If you need a setting that the console can't set, or want to require the sign-in, keep them instead and name your organization in them.
6. Send the pilot developers the sign-in instructions on the same day.
7. Check that your settings apply. Then turn on sign-in for everyone else, repeat step 5 on their computers, and send them the instructions.
8. Optionally, require the sign-in with a small managed settings file. That file also stops Claude Desktop from working on the computer.